`service_tier` has the value `"priority"` on `/v1/organizations/analytics/usage` for requests made under a Priority Tier commitment. In Claude Platform's Usage and Cost Analytics API (beta), that traffic counts as usage only. The matching `/v1/organizations/analytics/cost` endpoint adds zero token cost for those requests, and the commitment fee isn't in this data. Falling back to the Admin API's legacy `cost_report` doesn't fill the gap, as it leaves out Priority Tier costs too.